**Q: We run Claude Desktop through a cloud provider and require the Code sandbox. Can our people still try Code Mode?**

Yes, if you opt in. Claude Desktop v19.39161.1 (December 17, 2026) added the setting `codeModeWithSandboxEnabled` for third-party (3P) deployments. It is off by default. Setting it to `true` lets people on cloud providers use Code Mode, which is experimental, even where you require the Code sandbox.

Weigh the trade-off first: once it is on, the scripts that Claude runs in Code Mode execute outside that sandbox.

A second switch may be needed. If Claude Code's managed settings also require a sandbox, set `sandbox.allowCodeMode` to `true` in those managed settings as well.